A platform engineer named Ingrid is told to "put some approvals around Claude Code" and opens an editor, then realizes she doesn't know which actions need sign-off or from whom.

The tool for the job is Claude Code hooks, scripts that run before Claude acts and can allow, ask, or block. The work starts with a written list, though. Engineering leadership, together with change management and compliance, lists the human approval gates that must survive, such as change management sign-off, release authorization, and edits to protected paths. That list is the only infrastructure needed, and there are no other prerequisites.

Ingrid then expresses each gate on the list as a hook. In doing so she also fixes what counts as approval, since the gate defines it: an approved change ticket, for example, or the release manager's sign-off.